**Lab exercise: from a stored agent to a first reply about a repository**

*Goal.* Start a Claude Managed Agents session in Python on a GitHub repository and print the agent's answer. You need an `anthropic.Anthropic()` client named `client`, an existing `agent` and `environment`, and a `GITHUB_TOKEN` environment variable.

*Part 1: create the session.* The `title` argument names the session, and `resources` lists what gets mounted into it.

```python
import os

session = client.beta.sessions.create(
    agent={"type": "agent", "id": agent.id, "version": agent.version},
    environment_id=environment.id,
    async_tools={"type": "enabled"},
    title="Code review session",
    resources=[
        {
            "type": "github_repository",
            "url": "https://github.com/owner/repo",
            "mount_path": "/workspace/repo",
            "authorization_token": os.environ["GITHUB_TOKEN"],
            "checkout": {"type": "branch", "name": "main"},
        }
    ],
)
```

Replace `owner/repo` with your own repository. The entry mounts the `main` branch at `/workspace/repo`, and the token comes from the process environment.

*Part 2: listen, then speak.*

```python
with client.beta.sessions.events.stream(session_id=session.id) as stream:
    client.beta.sessions.events.send(
        session_id=session.id,
        events=[
            {
                "type": "user.message",
                "content": [{"type": "text", "text": "Review the auth module"}],
            }
        ],
    )
    for event in stream:
        if event.type == "agent.message":
            for block in event.content:
                if block.type == "text":
                    print(block.text, end="", flush=True)
```

This loop only prints text. A production loop also answers paused tool calls and reconnects, since a stream can fail or end before the turn is over.

*Check your understanding.*

1. Why is `send` indented inside the `with` block? A stream delivers only the events that occur once it is open. Sending first would leave anything emitted in the gap off this stream. The ordering is called stream-first.
2. Which argument carries the request? `events`, a list holding one `user.message` whose `content` is a list of blocks.
3. Which field would you edit to review another branch? `name`, inside `checkout`.